# Worked example: connecting an EU Datadog account to Claude Tag

Marta administers Claude Tag for a team whose Datadog account is on the EU site. She already has an API key and an Application key from one Datadog service account.

She opens **Organization settings > Claude Tag > Claude's connectors** and clicks **Add**. Three of the Datadog entries are for sites outside the US: **Datadog (EU)** at `api.datadoghq.eu`, **Datadog (AP1)** at `api.ap1.datadoghq.com`, and **Datadog (AP2)** at `api.ap2.datadoghq.com`. Her keys work only against the EU site, so she selects **Datadog (EU)**.

In the form she pastes the API key into **Claude's API key**. The next field, **Claude's application key**, isn't required, and she could save without it. Her engineers want Claude to read metrics, monitors, and dashboards, though, and those reads need the Application key, so she pastes it in. This is the organization's first Datadog credential on the tab, which means it will be on in every workspace and channel as soon as it is saved. That suits the team, and she clicks **Connect**.

Two engineers then try it. Jonas starts a new thread to debug a problem, and the thread picks up the connector with no extra step. Priya is working in a thread that began before Marta saved the connector. An existing thread doesn't pick it up automatically, so she asks for the service by name:

```text
@Claude use Datadog to check the logs for this error.
```

The same steps apply to an account on AP1 or AP2, with the matching entry selected in place of **Datadog (EU)**.